`@claude review` is a pull request comment command for Code Review, Claude's managed GitHub review service. It starts a single review and doesn't subscribe the pull request to push-triggered reviews. `@claude review once` does the same thing. Use either when you want one review now, such as in a repository whose Code Review setting is **Manual**, or when you want another review right away in a repository using one of the other modes.